`model` and `name` are the two body parameters of the beta Update Agent endpoint for Claude Managed Agents on Amazon Bedrock that are marked as impossible to clear. Each is preserved when omitted from the request. A `model` value, which is an inference profile ID such as `us.anthropic.claude-sonnet-5-5`, is a full replacement for the agent's model setting. The `name` is the agent's human-readable name; it must be non-empty, with a minimum length of 1 and a maximum length of 256 characters.